**Working out the next step from saved workflow state**

To decide what a multi-command workflow does next, a Claude Code slash command can load the file where earlier state was stored and read its YAML frontmatter. The `@` file-reference syntax brings the file into the command, and the frontmatter line `allowed-tools: Read, Write` names the tools it uses:

```markdown
Current stage: @.claude/plugin-name-workflow.local.md

[Parse YAML frontmatter to determine next step]
```

This approach is shown by the template described as "Continue deployment workflow" in the advanced-workflows reference of the command-development skill, in the plugin-dev plugin of Anthropic's claude-plugins-official repository.